Watching requests go out from a Python program that calls the Claude API needs no third-party logging library, since the Anthropic Python SDK relies on the built-in `logging` module. Two levels are offered. The lighter one, `info`, records each request as one line. The fuller one, `debug`, records the request bodies as well, prompts included, and it can expose credentials, so its logs have to stay private. The level is chosen by setting the environment variable `ANTHROPIC_LOG`.